**What Coefficient SuperAgent Is**

Coefficient SuperAgent is a plugin listed in the Claude marketplace. Its listing calls it "the data agent built for everyone." A data agent, in this sense, is a tool that takes a question about a company's business data and returns an answer drawn from the systems that hold that data. SuperAgent handles subjects such as pipeline, revenue and customers, and it works from the systems the company already uses.

Questions are asked in plain language. The listing's own example is "What was new pipeline by region last quarter?" The listing says SuperAgent answers such a question the way the company's data team would, and that the answer comes with the lineage to prove it. Lineage here means a record of where the numbers came from.

Answering like an internal data team depends on knowing how a particular business defines its terms. According to the listing, SuperAgent learns four kinds of context: the company's systems, its metrics, its business rules and its fiscal calendar. The data team can review and certify that context, which the listing presents as the way answers come to reflect how the business actually operates.

Results appear inside Claude itself, in three forms: charts, dashboards and data tables. A user can view a chart in the conversation and can also open the company's dashboards there, with the filters still working.